**Is there a community where lawyers who build things with Claude can compare notes?**

Anthropic announced one on October 28, 2026, when it said it was launching the Legal Ambassadors Program. Anthropic describes the program as a community for legal professionals who build with Claude, where they can share their work and learn from each other. At the announcement, Anthropic invited interested people to join a waitlist. The program was announced alongside the ready-to-use artifacts, interactive tools such as trackers and dashboards, that Anthropic added to Claude for Legal that day.